**An extra field and a tailored view of visits**

Ingrid looks after the sales tools at a solar installation company. She wants a data field of the team's own, a separate stream of website visits for one colleague, and a way to remove both once they stop being useful.

Four tools in the Leadfeeder connector for Claude match those tasks. Leadfeeder is the service that, according to its listing, shows which companies visit a website. For custom fields, the connector has `create_custom_field` and `delete_custom_field`. For custom feeds of web visits, it has `create_web_visits_custom_feed` and `delete_web_visits_custom_feed`. Each create tool has a delete counterpart, which covers Ingrid's later cleanup. To reach them, she adds the connector from the Claude marketplace on claude.com and signs in with her own Leadfeeder account.